A procurement manager at a mid-sized law firm is asked to shortlist software for reviewing deal documents. A partner wants to know whether large financial institutions already use any of the candidates. One name on the list is Hebbia, an AI platform that builds research and diligence software for financial professionals in institutional finance. According to a "Working at the frontier" article published on claude.com on July 13, 2026, Hebbia serves more than a third of the top 50 asset managers, along with tier-1 investment banks and law firms. The article describes those customers as making decisions from analyses that span thousands of dense documents, where one wrong number can change the outcome of an entire deal. The manager can report both the client base and that date to the partner.